**`served_version_pinned` in the Claude Enterprise Plugins API**

`served_version_pinned` is the plugin field that reports whether an organization-owned plugin is fixed to a chosen version instead of following its newest one. It turns `true` in three cases: you choose a version through the API, an administrator chooses one in claude.ai, or a member or administrator publishes a version into the plugin and the publish goes through. The API route is:

```
POST /v1/organizations/plugins/{plugin_id}
```

A pinned plugin cannot be unpinned. Any of the three actions can pin it again later, either to the same version or to a different one.